**Q: A hook of mine launches a second `claude` with `CLAUDE_CODE_EVEN_MORE_DANGEROUSLY_SKIP_PERMISSIONS=1` right on the command line, and it's ignored. Bug, or a protection I can count on?**

It's expected behavior, but don't count on it for protection. The variable has no effect on a `claude` started inside another Claude Code session, whether from that session's Bash tool or from a hook, even when it appears on the command line. Critical-path removals keep their usual prompt or denial. To make it work, start `claude` from your own shell.

This nested-session limit shouldn't be treated as a security boundary. The variable itself (v2.1.311 or later) lets `rm` and `rmdir` on critical paths run unprompted in `bypassPermissions` mode and belongs only in an isolated environment you can afford to lose.